**Enforcing the required organization for Claude Console sign-in**

An administrator of Claude Desktop on 3P, the third-party deployment of the app, who looks for the setting labeled "Enforce Required organization for Claude Console sign-in" will find it among the Connection settings. It is not marked as working with Admin Console deployments, since it lacks the Admin Console badge. The managed-configuration key behind that label is `enforceConsoleSignInOrgList`.